Component View in the Zoom Meeting SDK, which embeds a meeting in a chosen DOM element, is set up in four steps in the Zoom plugin's Embed Meetings guide: import `ZoomMtgEmbedded` from `@zoom/meetingsdk/embedded`, create a client, initialize it with `zoomAppRoot` and `language`, and then join.

```javascript
import ZoomMtgEmbedded from '@zoom/meetingsdk/embedded';

const client = ZoomMtgEmbedded.createClient();

client.init({
  zoomAppRoot: document.getElementById('meetingSDKElement'),
  language: 'en-US',
});

client.join({
  sdkKey: 'YOUR_SDK_KEY',
  signature: 'YOUR_SIGNATURE',
  meetingNumber: 'MEETING_NUMBER',
  userName: 'User Name',
});
```